The `BetaWebhookSessionStatus...EventData` family in the Claude API's beta webhooks has four members. `BetaWebhookSessionStatusIdledEventData` is the idled status type, `BetaWebhookSessionStatusRescheduledEventData` is the rescheduled one, `BetaWebhookSessionStatusRunStartedEventData` covers run started, and `BetaWebhookSessionStatusTerminatedEventData` covers terminated. The status type for idling is a separate object from `BetaWebhookSessionIdledEventData`, whose name lacks the word `Status`.